Can engineers read the prompts and responses that arrive in their company's bucket under Enterprise Frontier Safeguards (EFS), Anthropic's Zero Data Retention beta for eligible organizations? They can't. What EFS writes there covers prompts, responses, and the model's reasoning, and it is encrypted in a format that is Anthropic's. The organization owns the storage but its team has no way to read the contents, which go by the name Sealed Safety Data.